**`CLAUDE_CONFIG_DIR` in Claude Code**

`CLAUDE_CONFIG_DIR` relocates Claude Code's home-directory files. Without it, they live in `~/.claude`, the `.claude` folder in your home directory, which on Windows is `%USERPROFILE%\.claude`. Once you set `CLAUDE_CONFIG_DIR` to another location, Claude Code stores three things there instead: your settings, your session history and your plugins.